The service tiers feature, which governs request prioritization through Priority Tier, Standard and Batch, has stable status on the Claude API while also being marked legacy. It is available on select models only, with these IDs:

- `claude-fable-5`
- `claude-haiku-4-5-20251001`
- `claude-opus-4-8`
- `claude-opus-4-7`
- `claude-opus-4-6`
- `claude-sonnet-4-6`
- `claude-opus-4-5-20251101`

On the Messages API, using Priority Tier with these models takes an existing commitment, which is no longer sold. Managed Agents does not support service tiers.